The monitoring board for an agricultural-advice chatbot has been green all week. It is fed by one Admin API field, `healthy`, for the company's Amazon S3 bucket. The developer wants to be sure green means data is really arriving.

That field can't confirm it. For customer-owned storage with Enterprise Frontier Safeguards (EFS, in beta), `healthy` says whether the bucket passed its latest check, and `last_checked_at` says when that check ran. If a day's check ends without a result, both keep their old values. A bucket that has stopped working can therefore go on reporting `healthy` as `true`.

A more direct signal is in the bucket. While the chatbot is sending requests, the developer watches for new objects under `slab/` or `safeguards-data/slab/`. He can keep the two fields on the board and add an alert for when requests flow but new objects stop appearing.